Priya is scripting the last step of a deployment for her bank's analyst tooling. She wants the step to say "give everyone the newest build" and plans to send the word `latest` in place of an ID.

The Update Plugin endpoint of the Claude Plugins API (Claude Enterprise organizations only, and not those with HIPAA readiness enabled) does not accept `latest`. It needs two explicit identifiers. The path parameter `plugin_id`, prefixed `plugin_`, says which organization-owned Plugin to change in `POST /v1/organizations/plugins/{plugin_id}`. The body parameter `served_version_id`, a string prefixed `pluginver_`, names the stored version to serve to members:

```json
{
  "served_version_id": "pluginver_01KaZmQpRsTuVwXyZ2b4c6d8"
}
```

Her script has to supply the real version ID each time. The request also pins the served version to that ID, and pinning cannot currently be undone.